**Git for Windows and Claude Code**

Git for Windows is recommended when Claude Code runs on native Windows, because it lets Claude Code use the Bash tool. It is a recommendation with a fallback: if Git for Windows is not installed, Claude Code uses PowerShell as its shell tool instead. The recommendation does not extend to WSL setups, which do not need Git for Windows.